Claude Opus 5.6 can work against an advisory token allowance on Claude Platform on AWS, yet it is not listed for that on Microsoft Foundry (hosted on Azure). Gaps like this arise because each platform has its own model list for the feature. The Messages API offers it in beta on the Claude API, on Claude Platform on AWS, on both the Anthropic managed and Google managed forms of Claude Models on Google Cloud, and on Microsoft Foundry under either Anthropic or Azure hosting. Its name is task budgets.